An easy detail to mix up when preparing self-hosted Claude Managed Agents on Kubernetes for large dynamic workflow runs (beta) is which resource is a request and which is a limit. The 4 vCPUs recommended for servers that often near 128 concurrent workflow agents are a request. The 8 GiB of memory, or 9 GiB if the Files API is in use, is a limit. Both go in the server values file beneath `server.resources`, so the keys to write are `requests.cpu` for the processor and `limits.memory` for the memory.